League signed its Claude Enterprise agreement on a Friday and had the whole company live by Monday, according to Anthropic's case study on the healthcare company. The security foundation for company-wide AI access took longer: less than a quarter, according to Signy Roland, League's AVP of AI Transformation. League keeps patient data in a separate environment that Claude does not have access to, and it placed strict limits on what agents could do as controls were put in place.